A sandboxed command on Windows that tries to reach a local development server or a local database fails to connect under the default settings of Anthropic Sandbox Runtime (srt). The same holds for a server launched by another sandboxed command. The sandbox's own proxies are the only `localhost` endpoints a sandboxed command can connect to by default in srt's Windows support, which is in alpha.